An Enterprise administrator named Gareth is testing his model restrictions in Slack. He tries a disallowed model in a team channel and then in a private chat with Claude, and he wants to know why the two might differ.

Claude Tag applies the `availableModels` allowlist from Claude Code server-managed settings in only some Enterprise organizations. Where it applies, channels and direct messages work differently.

Channel sessions run as the agent identity the organization provisioned, and without the server-managed settings. If someone in a channel asks to switch to a model outside the allowlist, Claude may decline, but that check doesn't always run, so Gareth shouldn't count on a refusal every time.

One-to-one direct messages take another path when the member's linked Claude account belongs to the organization. Claude then runs on that member's own account, and that account receives the allowlist.